A workload with an Okta service application identity can obtain a short-lived Anthropic access token for calling the Claude API. It first proves its identity to Okta and requests an OIDC access token with the OAuth 2.0 `client_credentials` grant. Okta answers with a signed JSON Web Token (JWT), which the workload then trades with Anthropic for the short-lived token. This arrangement is Workload Identity Federation (WIF), with Okta serving as the workload identity provider.